**Q: If Claude for Manufacturing drops "Rev 2" from a part number to get a match, don't we lose the revision?**

No, it is kept. Stripping the revision suffix is rung 5, the last step of the normalization ladder in the plugin's `data-consolidate` skill. It lets `4471-B` match `4471-B Rev 2`, on the reasoning that a revision is extra information and not a different part.

When rung 5 fires, the stripped revision goes into its own column, and the report states that revision data existed on one side only. The skill's join-keys reference says: "Stripping it to make the join work is correct; losing it is not." Because the rung changes meaning, it always carries its own proposal.